**New to running this. I switched our Claude Enterprise MCP tunnel on Kubernetes to a new connect token by creating a fresh Secret, and the Owner revoked the old token. Is there any cleanup left for me?**

Yes, delete the old Secret. When you switched, you recorded the previous name from `tunnel.connectTokenSecret` in your Helm values before setting the new name there. The Secret with that recorded name is the one to remove, and you remove it in each cluster where you created a new Secret for the new token.

This deletion comes after the Owner's revocation. It applies to installs where you create the token's Secret yourself. Where a secrets tool wrote the new token into the existing Secret and you restarted the pods, you keep that Secret.